A tool call that needs confirmation gets no reply from the basic loop for following dynamic workflow runs in Claude Managed Agents (beta). Such calls come from `always_ask`, or from `auto` with no determination, and carry `evaluated_permission` `ask`. The loop's filter passes them over: `if (event.evaluated_permission !== "allow") break;` in TypeScript, `case "agent.custom_tool_use" if event.evaluated_permission == "allow":` in Python. They stay paused with no end unless you add a branch for `agent.tool_use`, `agent.mcp_tool_use` and `agent.custom_tool_use` events marked `ask`. Unattended, it should deny. Approving everything is ruled out, because that converts `always_ask` into always allow.